**Did the large system prompt get reused?**

Suppose a TypeScript application sends a long document to Claude Opus 5.6 with caching enabled and then repeats the request. The Claude API answers the reuse question in the `usage` object of each response. Tokens pulled from the prompt cache appear in `cache_read_input_tokens`, tokens stored into it appear in `cache_creation_input_tokens`, and whatever went through uncached appears in `input_tokens`.

```typescript
const response = await client.messages.create({
  model: "claude-opus-5-6",
  max_tokens: 16000,
  cache_control: { type: "ephemeral" },
  system: "You are an expert on this large document...",
  messages: [{ role: "user", content: "Summarize the key points" }],
});
console.log(response.usage.cache_read_input_tokens);
console.log(response.usage.cache_creation_input_tokens);
console.log(response.usage.input_tokens);
```